**Where prompt caching ranks among free wins**

Prompt caching on the Claude Platform caches repeated context so that later requests can read it from the cache. Anthropic's guide to optimizing for cost and intelligence sorts its levers into tradeoffs, which exchange cost for intelligence, and "free wins," which cut spend without touching quality. Prompt caching is named the largest free win. The other members of that group are token hygiene, a prompt audit against the model being run, and batch processing at 50% off for work that can wait up to 24 hours.